Keeping Claude's inference within the US is possible for organizations on an Enterprise plan with usage-based billing, which can restrict it there. Without that restriction, the default on Team and Enterprise plans is that processing may pass through data centers in four regions: the US, Europe, Asia and Australia. Where the data is stored is a different question, and the answer on both plans is the United States.